Mei-Lin designs the interface for a travel-planning chatbot. Her team had been displaying Claude's reasoning as it came in so that customers could tell the bot was working on a long itinerary. After moving to Claude Opus 5.6, that live feed was gone, and she needed another way to signal activity during the wait.

Anthropic addressed this case in its changelog on Dec 21, 2026. Thinking summaries, the summaries of Claude's thinking, are no longer streamed on Claude Opus 5.6 and Claude Sonnet 5.6, so they cannot serve as a running indicator there. The entry's suggestion reads: "If your app streams thinking to show progress, you can show a streamed token count (beta) instead." Mei-Lin can therefore replace the scrolling reasoning with that count, keeping in mind that Anthropic labeled the feature as beta.